**On Linux I launch Claude Code from a plain terminal, not from tmux, and I'd like to keep doing that. Can my agent team still use split panes?**

Yes. On macOS, Linux or WSL, the experimental agent teams feature can give each teammate its own pane even when you run Claude Code outside tmux and iTerm2. Install tmux, set `teammateMode` to `"tmux"` in `~/.claude/settings.json`, and restart:

```json
{
  "teammateMode": "tmux"
}
```

Expect the panes to open in a separate tmux session. To watch them, find the `View teammates` line at the Claude Code prompt, copy the command it shows, and run that command in a second terminal.